**Q: Claude Fable 5.2 and Claude Opus 5.6 both sound like "long-running agent" models to me. What kind of job goes to each?**

They do overlap on long runs, but their example use cases point in different directions.

Claude Fable 5.2, the starting point for the highest available capability, is matched with agent sessions lasting hours, multistep deep research, and analysis that is carried all the way to a finished document, spreadsheet, or deck.

Claude Opus 5.6, the starting point for complex agentic coding and enterprise work, is matched with multihour autonomous coding agents, large-scale refactoring, complex systems engineering, vision-heavy workflows, and computer use.

An agent that researches a topic and delivers a slide deck resembles the Claude Fable 5.2 examples. One that reworks a large repository resembles the Claude Opus 5.6 examples.